**Surely an admin credential outranks everything else?**

*I'd expect the Admin API key to be the most powerful one we hold. Can our exporter use it for claude.ai project attachments through the Compliance API?*

It can't. The Compliance API chat, file, project and attachment endpoints answer an Admin API key (`sk-ant-admin01-...`) with 403 Forbidden.

The exporter needs a Compliance Access Key, which starts with `sk-ant-api01-...` and is created in claude.ai. No other key type is granted the two scopes involved: `read:compliance_user_data` for retrieval and `delete:compliance_user_data` for the delete endpoints. Provision that key with the read scope for your export. These endpoints are also limited to Claude Enterprise organizations.